**Getting text back into context after Claude Code compacts**

Long conversations in Claude Code get compacted, and much of the detail is lost in the process. To restore what matters, you need code that runs immediately after compaction and whose printed output re-enters the conversation. PostCompact sounds like the right event but is the wrong choice for this job. The hook that does it is SessionStart configured with `"matcher": "compact"`, because SessionStart is one of the events where plain text on standard output joins the context.